A malformed `.mcp.json`, `.lsp.json` or `hooks/hooks.json` in a Claude plugin leads to a crash, since the runtime probes these files every time. To catch this in CI, each of them is parsed as JSON in the folders a PR changed. Alongside that, every in-repo plugin folder touched by the PR is passed to `claude plugin validate`. In the `validate-plugins` action of anthropics/claude-plugins-community, the parse check is step 41 (aux-files) and the folder validation is step 40 (cli-local).